A birdwatching app's agent is supposed to check online for recent sightings near the user. The company runs self-hosted Claude Managed Agents with `bedrock` as its inference provider (the service that answers the server's model calls), and `bedrock` supports neither of the built-in web tools, `web_search` and `web_fetch`. The developer assumes that web access means changing clouds.

It doesn't. Three kinds of tool are available whichever provider the server uses: custom tools, MCP tools, and the tools that the team's workers run. That covers `anthropic`, `bedrock`, `vertex`, `foundry`, and `gateway` alike. The developer can stay on `bedrock` and give the agent web access through a custom tool or an MCP server. The same route serves a `vertex` server, which has `web_search` without `web_fetch`, and a gateway in any format other than `anthropic-messages`.